`validateAgent(agentId)` is the example check that the co-browsing guide in the partner-built Zoom plugin (anthropics/knowledge-work-plugins) uses to verify agent credentials before a Zoom Cobrowse token is generated. It looks the agent up in the app's database and throws "Agent not authorized for cobrowse" when no record exists or the record lacks the `cobrowseEnabled` flag. Otherwise it returns the agent.

```javascript
// Verify agent credentials before token generation
async function validateAgent(agentId) {
  const agent = await database.agents.findOne({ id: agentId });
  
  if (!agent || !agent.cobrowseEnabled) {
    throw new Error("Agent not authorized for cobrowse");
  }
  
  return agent;
}
```